A tutoring app has a collapsible panel labeled "Reasoning" that stays empty, even though events arrive while the agent works on a long physics problem.

In Claude Managed Agents (beta), the `agent.thinking` event is a progress signal only. It says that the agent is making forward progress through extended thinking, and it does not carry the thinking content. It suits an activity indicator, and it cannot fill a text panel. What the student should read comes in `agent.message`, which holds the agent's response content blocks.

Long tutoring sessions may also produce `agent.thread_context_compacted`. That event means the conversation history was compacted to fit the context window. The developer can replace the empty panel with a spinner driven by `agent.thinking`, render `agent.message` as the reply, and log compaction events for debugging.